**Hidden-comment refusal: what does it cost to clear the attestation and move on?**

*Experienced admin, short on time. The Security posture page in claude.ai says the attestation has a comment it no longer shows for our organization.*

Clearing does end this particular refusal, at two costs. The hidden comment is deleted, and that deletion cannot be undone. An attestation that is still in effect also ends. On top of that, the page does not always offer a way to attest on the control again after a clear.

Contact your Anthropic account team before you clear; the refusal message itself asks you to do so. Don't count on the confirmation to stop you, since for this message it usually doesn't mention the comment at all.